A home-renovation planner gave its session an advisor to consult, and the product team wants to count consultations per project. The developer has been scanning the lead agent's prose for phrases like "after getting advice," which misses most cases.

A reserved name does the job exactly. In Claude Managed Agents (beta), advisor consultations emit the same thread events as other session threads, under the name `anthropic.advisor`. No separate event type is needed; you match on that string in the primary thread's stream, `/v1/sessions/{session_id}/events/stream`.

The field to check depends on the event. On thread lifecycle events, such as `session.thread_created` and the `session.thread_status_*` events, the name is in `agent_name`. On the advice delivery, it is in `from_agent_name`. An advisor thread terminates when its consultation ends, so `session.thread_status_terminated` with that `agent_name` is expected.